**`logging/tail` and `events/stream` in the MCP Inspector CLI**

`logging/tail` and `events/stream` are examples of methods that the MCP Inspector CLI client rejects. They belong to the group of stream-only or session-only methods, which do not fit the way the CLI works: each run connects to a Model Context Protocol server, invokes one request, prints the result, and exits. A process that exits can't hold a stream open.